A backend engineer at a recruiting agency finds her Zoom listener flooded: every join, leave and screen share arrives, though she only cares about finished interview recordings. She wants to cut the volume.

For an app receiving too many events, the Zoom plugin's WebSockets event reference suggests three remedies. The plugin is a partner-built Claude plugin in Anthropic's knowledge-work-plugins repository.

1. Subscribe selectively, to only the events that are needed.
2. Filter in the handler, dropping events that don't match the criteria.
3. Use multiple subscriptions to route different events to different handlers.

Her case fits the first remedy: she unchecks events such as `meeting.participant_joined` and `meeting.sharing_started` and keeps `recording.completed`. If she later needs only some of those recordings, filtering in the handler covers that, and a second subscription could send meeting events to another handler.